Does a self-hosted Claude Managed Agents sandbox have to accept incoming connections from Anthropic? It does not, because Anthropic never dials in. Work reaches your infrastructure when the worker process you run reaches out and long-polls Anthropic's work queue. For environments with `config.type: "self_hosted"`, where tools execute in a container you control, this model is called outbound-only connectivity.